Skills that were published to your Claude Team or Enterprise organization, or provisioned by its owner, are added from a directory instead of being enabled from the skills list. Turning one of them off later clears it from your sidebar while the directory keeps it available for re-enabling. The way in starts in Cowork's left sidebar: choose "Customize," or "Explore" in the new look, then press "+" to open the directory. On the Skills tab, locate the skill you need and finish with "Install."